**`defer_loading` and `eager_input_streaming`: two relocations in one upgrade**

`defer_loading` and the fine-grained streaming switch both change places when a Claude API integration upgrades to the `computer_toolset_20260801` computer use toolset. The first leaves the `tools` entry and goes into `configs`, set to the same value on every enabled member. The second stops being a header: sending `fine-grained-tool-streaming-2025-05-14` with the toolset returns a 400 error. Its replacement is `eager_input_streaming: true`, placed on each user-defined tool that needs fine-grained streaming. A tool that lacks the field loses fine-grained streaming without any error.